**Deprecation status of `notifications/message`**

`notifications/message`, the Model Context Protocol (MCP) notification that carries log messages from server to client, was deprecated as of protocol version 2026-07-28 under SEP-2577. The deprecation applies to both of its schema types: `LoggingMessageNotification` and `LoggingMessageNotificationParams`. Deprecated does not mean removed in that version, because the feature remains in the specification for at least twelve months. MCP's deprecated features registry covers it.